**Q: What actually happens to users if I change a resource's `id` format in terraform-provider-anthropic?**

They end up with the resource created twice. According to the Anthropic Terraform provider's REVIEW.md, a changed `id` format makes `Read` miss the resource, so it falls out of state and is created a second time. Changing the import ID format does separate damage: it breaks `import` blocks and runbooks. REVIEW.md places both under the class of breaking change in which existing state no longer reads, or reads as something else, and it tells reviewers to report a breaking change as a blocking finding (Important, fix before merge).